**Q: I know the Claude Messages API well. How much must I relearn for Claude Models on Google Cloud (Google managed)? Can I paste my JSON body into cURL, `model` field included?**

There is little to relearn, as the request is almost the same as a Messages API request. Two main things change: where the model is named, and how the version is supplied.

Your body does need editing. On this offering, the Agent Platform endpoint URL identifies the model, so remove `model` from a cURL request body. The second change is that `anthropic_version` goes in the body instead of a header. A body then looks like this:

```json
{
  "anthropic_version": "vertex-2023-10-16",
  "max_tokens": 1024,
  "messages": [{"role": "user", "content": "Hey Claude!"}]
}
```